**Q: How do I get Claude to slow down and stop firing tools all at once?**

Ask for sequential execution in your prompt. Claude's latest models run independent tool calls in parallel by default, meaning they issue several calls together when none depends on another, but you can turn that tendency down with plain instructions. This wording is a sample for reducing parallel execution:

```text
Execute operations sequentially with brief pauses between each step to ensure stability.
```

It's worth trying when parallel work strains your environment, for example when bash commands running simultaneously bottleneck system performance.